**The Law-Student Cold-Start Interview: Setting Up Around One Person**

Anthropic's claude-for-legal GitHub repository contains a plugin for law students, from 1L through bar prep. Its setup step is a skill named cold-start-interview, which combines an about-you interview with a materials intake. The skill contrasts itself with the other cold-start interviews in claude-for-legal: those learn an organization, while this one learns the individual. It aims to find out how the student studies, what the student avoids, and whether the student wants to be pushed or scaffolded.

The interview asks about classes, bar jurisdiction and learning style, which it frames as a choice between "drill-me" and "explain-to-me." It also collects study materials: past outlines, graded essays, old exams, MBE sets, syllabi and papers.

Five parts give the interview its shape, numbered from zero. Part 0 establishes who is using the plugin (student, grad or other) and what is connected, including whether document storage is available. Part 1 covers where the student is. Part 2 turns to how the student learns and settles the drill-me or explain-to-me question. Part 3 sorts out what is strong, what is shaky and what the student avoids. Part 4 is the materials intake.

That last part has a numeric goal of 10 to 20 items. When a student shares fewer than 10, the skill adds a `LIMITED DATA` flag to the practice profile, the file in which the interview's results are stored. The plugin's README says that downstream skills will be thinner under that flag until more material is added.